Adding two days of Claude spending in a dog-walking marketplace's Python script produced `"42501800"`, a glued-together value that no one could explain. The script had joined two pieces of text.

Every cost from `/v1/organizations/cost_report`, the cost endpoint of the legacy Usage and Cost API, is a decimal string. Its unit is the lowest unit of USD, the cent. A value of `"4250"` therefore means $42.50, and `"1800"` means $18.00. The fix has two steps: parse each string as a number, then divide by 100 before displaying dollars.

```python
from decimal import Decimal

cents = Decimal("4250") + Decimal("1800")
dollars = cents / 100  # 60.5
```

Skipping the division overstates spending a hundredfold. The endpoint works for Claude Console organizations with Admin API credentials, and new integrations are directed to the Usage and Cost Analytics API (beta).